Anthropic may give your company a later date for one particular Claude model. In that case, you complete setup for that model by the date you were given, though accepting the terms might be required earlier. Without such a date, everything has to be done before you make the offer to a customer. Both rules govern zero data retention (ZDR) for end customers, which you offer to your eligible customers when you run their requests on models that require data retention.